**Where to find diagnostics for a broken Zoom Team Chat integration**

A developer whose Zoom Team Chat app fails at authentication, receives no webhooks, has Bot JID trouble, sends messages that never show up, or renders buttons that do nothing can look these symptoms up in one document. That document is "Common Issues and Solutions", stored at `partner-built/zoom-plugin/skills/team-chat/troubleshooting/common-issues.md` in the anthropics/knowledge-work-plugins GitHub repository. It belongs to the team-chat skill of the Zoom plugin, which helps Claude plan, build and debug integrations with Zoom.